# Code review: a file-by-file plugin upload whose manifest is not found

The script under review publishes a plugin through the Plugins API, which only Claude Enterprise organizations without HIPAA readiness can use. It runs on the Python SDK with an Enterprise Admin API key. `manifest` and `skill_md` are open binary file objects.

```python
plugin = client.organization.plugins.create(
    files=[manifest, skill_md],
    marketplace_id="marketplace_01Lp8uM5qS1yG6tV3aW4kQ7r",
)
```

**Comment 1, blocking: the paths are lost.** The SDK sends a bare file object under its base name only. `POST /v1/organizations/plugins` reads each part's file name as that file's path inside the plugin, so the manifest arrives as `plugin.json` and is not found. It has to arrive as `.claude-plugin/plugin.json`. Pass `(filename, file)` tuples:

```python
client = anthropic.Anthropic()

with (
    open(".claude-plugin/plugin.json", "rb") as manifest,
    open("skills/account-research/SKILL.md", "rb") as skill_md,
):
    plugin = client.organization.plugins.create(
        files=[
            (".claude-plugin/plugin.json", manifest),
            ("skills/account-research/SKILL.md", skill_md),
        ],
        marketplace_id="marketplace_01Lp8uM5qS1yG6tV3aW4kQ7r",
    )
```

If this job moves to tooling that cannot set a part's path, send the plugin as one archive.

**Comment 2: confirm the destination.** A marketplace is the collection that holds the plugin. A create aimed at one that is synchronized from Git returns `400`, and so does one aimed at a marketplace that already holds 1,000 plugins. The remedy is to pick a different `manual` marketplace, or to change the repository instead.

**Comment 3: this call also sets what members are served.** It makes an organization-owned plugin and its first version at once, and that version becomes the served one. Make sure the key has `write:plugins`, which the endpoint requires, and keep the returned plugin object for its `id`.